**What can act outside some of Chat's limits**

Running on the device as the user places a component outside some of the limits that bind Claude in a Chat conversation. In Claude Desktop on third-party (3P), the app applies those limits to Claude directly, so they are more than hidden interface controls. The components that run as the user, and so escape part of the restrictions, are the hooks and mods of a plugin loaded by the conversation.